**I've been looking at the ASOSpy plugin for Claude, and my understanding is that it's only good for keyword research on the App Store. Is that right?**

No, it covers more than that. Keyword research is one of its functions, but the ASOSpy listing in the Claude marketplace also says Claude can use it to find apps and to read installs and revenue estimates, top charts, user reviews and ad data. It is not limited to Apple's store either: the listing names both the App Store and Google Play. Claude gets this data through the ASOSpy MCP server. The listing calls the revenue figures estimates, so they should be read as approximations.